**Q: What are the exact tool names for campaign work in the Attentive MCP server?**

The Attentive MCP server connects an Attentive account to Claude and other AI assistants, and its Claude marketplace listing names its tools. The campaign tools include these nine:

```
create_campaign
create_campaign_message
create_campaign_message_group
delete_campaign
delete_campaign_message
delete_campaign_message_group
get_campaign
get_campaign_message_group
get_campaign_metrics
```

Three names begin with `create_` and three with `delete_`, and each of those two sets covers campaigns, campaign messages and campaign message groups. The remaining three begin with `get_` and refer to a campaign, a campaign message group and campaign metrics. The server instructs AI assistants to request the user's confirmation before creating or changing content, scheduling sends, or changing live programs.